**Why would thread-handling code need a `replayed` boolean? Replaying on every 404 seems simpler.**

The flag detects conversations the API can't store. With message threads (beta) on the Claude Messages API, a replay means resending the whole conversation in a new `thread={"type": "create"}` request after a continue fails. If the very next continue returns `thread_not_found` again, always replaying would have you resend everything after a failed continue on each turn. Stop threading instead and send that conversation without `thread`. In Python, with `code` read from `error.details.error_code`:

```python
if code == "thread_unsupported_request" or (code == "thread_not_found" and replayed):
    threaded = False
```

Set `replayed = previous_id is not None` after a successful create request, where `previous_id` is still the prior reply's `id`, and reset it to `False` after a successful continue.